At a regional credit union, Tomás writes the member newsletter and has a webinar to turn into posts. A colleague mentioned a bundle of ready-made marketing helpers for Claude, but Tomás can't add it, because his admin controls such add-ons and hasn't released this one yet.

The bundle is the Marketing plugin for Claude Cowork. It holds skills for content and campaign work: creating content, planning campaigns, analyzing performance, maintaining brand voice, tracking competitors, and reporting on what's working. Once the plugin is added, a user describes the task and the relevant skill runs.

Tomás doesn't need to wait for it. The plugin is optional for webinar repurposing, so he can skip that step. A prompt asking Claude Cowork to draft a blog post, a LinkedIn thread, and three short social posts from the webinar works without the plugin.